# Risk register: launching sign-up with Claude from a connector

This register lists what can interrupt or block a launch in which new users sign up for an application while adding its connector in Claude.

**Risk 1: a redirect URI change narrows sign-in.**
*Trigger:* The OAuth app in the Claude Console needs a redirect URI pointing to our authorization server. Where none is registered, we add one on the **Settings** tab and click **Save changes**.
*Effect:* On a live app, the new URI can start a review, and the review can limit sign-in to test users.
*Response:* Check first whether a registered URI already points there, since nothing then needs adding.

**Risk 2: opening the app locks out colleagues.**
*Trigger:* **Who can link**, also on the **Settings** tab, reads **Limited to your organization**, so the app must be opened to other people.
*Effect:* Organization members who aren't test users can be unable to sign in until Anthropic approves the app.
*Response:* Tell members beforehand. If the setting reads **Test users only** instead, the step is to add our test users.

**Risk 3: a pre-connection form disqualifies the connector.**
*Trigger:* A roadmap item introduces a region picker or a server URL field in Claude.
*Effect:* The connector no longer meets the requirement that Claude shows no form before it connects.
*Response:* Keep such forms out of the connection step.

**Risk 4: the feature changes under us.**
*Trigger:* Signing in with Claude is a Beta Service, which is prerelease software.
*Effect:* Endpoints, parameters and behavior can change during the beta, and production suitability isn't assured.
*Response:* Review our agreement with Anthropic (for example the Commercial Terms of Service) and the Service Specific Terms, which cover the service.